A reconciliation job at a staffing company compares Claude Enterprise team rosters against the HR system. It fetches the list of groups successfully, then cannot retrieve who is in any of them.

The two halves of the job need different scopes, which are the permissions attached to a Compliance Access Key. In the Compliance API, listing groups with `GET /v1/compliance/groups` and retrieving one with Get Compliance Group both require `read:compliance_org_data`. The members endpoint, `GET /v1/compliance/groups/{group_id}/members`, requires `read:compliance_user_data`. A key holding only the first scope covers the group list and not the membership calls.

The developer should create the Compliance Access Key with both scopes. One key can then complete the full walk: list the groups, take each group's `id`, and request that group's members for comparison with the HR records.